**Standard-to-Premium upgrade on a Claude Team plan**

A Standard-to-Premium upgrade on a Claude Team plan is a reassignment, not a new purchase. In Organization settings > Members, find the member, click the dropdown under Tier, and select "Premium." If the plan includes Premium seats but all are assigned, a prompt to purchase an additional Premium seat appears. A plan with zero Premium seats must add one before the option shows. Upgrades are prorated by billing cycle, with the price difference charged immediately.